# How to move one project from standalone Claude Design to Claude

Standalone Claude Design (claude.ai/design) closes on December 14, 2026. These steps turn one project into an artifact in Claude. Only the project's owner can run them. On Team and Enterprise plans, artifacts must be on for the organization, and on Enterprise plans with custom roles your role needs them too.

1. Open the project at claude.ai/design.
2. Start the review from the pop-up or from the banner above the project.
3. Read what will move, what will work differently, and what will stay behind. You can download a .zip copy here.
4. If the review counts files that can't move, open "Stays here" to see each file with its reason. A move started from the Artifacts page in Claude labels this list "Left out."
5. Choose how to handle those files. Click "Cancel," repair them in the standalone version, and start the review again; fixing files requires a paid plan. Or click the button showing the count, such as "Move without 3 files," and everything else moves.
6. Confirm, and leave the tab open until the move finishes.
7. Find the project on the Artifacts page in Claude.

**What is permanent afterward.** The standalone copy turns read-only for everyone, with no way to reverse it. Chats and comments remain in that copy and can be read until the site closes. Most sharing carries over.

Files you skipped can't be moved later. They sit in the read-only copy and are deleted some time after the closure. The project's .zip download includes them, so download it from the standalone version before December 14, 2026 if you need them. The moved project lists them under "Left out" in its "Move report."